**Q: We'd like to spread our OpenShell sandboxes over a few machines. Can the openshell-policy reference in claude-quickstarts handle a fleet?**

Not as shipped, because it works on one sandbox host. The ledger, the stops, the evidence and the starting grants are files on a single machine, and a second host has its own set. A stop on one host therefore does not reach the other, and shrink, which removes unused access, would drop a rule that is used only on the other host. A fleet needs those four in a shared store, which the reference does not build. On the one host, the dispatcher, reviewer, collector, `stop` and `resume` all write `state/`, so they run as the same account.